**Reference by model family: interleaved thinking where both Claude APIs are offered**

Interleaved thinking lets Claude reason after a tool result and before its next action. As a part of adaptive thinking, it is on by default in the Messages API. Managed Agents sets adaptive thinking for you, so interleaving there is always on.

This entry covers three platforms that offer the feature through both the Messages API and Managed Agents: the Claude API, Claude Platform on AWS, and Claude Models on Google Cloud (Anthropic managed).

**Claude Fable.** Fable 5, Fable 5.1 and Fable 5.2 are available on all three platforms.

**Claude Opus.** All three list the same six versions as available: Opus 4.6, Opus 4.7, Opus 4.8, Opus 5, Opus 5.5 and Opus 5.6.

**Claude Sonnet.** Sonnet 4.6, Sonnet 5, Sonnet 5.5 and Sonnet 5.6 appear on each platform.

**Claude Haiku.** Haiku 5.5 is available across the three.

**Claude Mythos.** This family is where the platforms differ.

| Platform | Mythos models with interleaved thinking |
| --- | --- |
| Claude API | Mythos 5, Mythos 5.1, Mythos 5.2, Mythos Preview |
| Claude Models on Google Cloud (Anthropic managed) | Mythos 5, Mythos 5.1, Mythos 5.2 |
| Claude Platform on AWS | None listed |

Every model named above has the feature in both APIs on the platforms where it appears.

**Older models.** On each of the three platforms, Claude Opus 4.5 and Claude Haiku 4.5 have interleaved thinking in beta, on the Messages API alone, and only with extended thinking, which is deprecated. Neither model is listed for interleaved thinking in Managed Agents.